# Do and don't: first week with agents on a self-hosted server

These rules are for developers who know hosted Claude Managed Agents and now build against a self-hosted server.

**Don't** take the shared API to mean identical features. For some features the server needs a setting first, for others a hosted example needs a change, and some features differ.
**Do** check the documented differences from the hosted service before you move an existing application.

**Don't** expect an agent to search or fetch on a server where web tools haven't been turned on.
**Do** turn them on first, and find out which ones exist, because that depends on the server's inference provider.

**Don't** copy the prebuilt skills from the hosted Skills guide's examples. They aren't available on a self-hosted server.
**Do** upload custom skills, each with its files in one top-level folder, such as `my-skill/SKILL.md`.

**Don't** build session-following code on the first example in the hosted Session event stream guide, which closes the stream at any pause.
**Do** leave the loop on `session.status_idle` only when the stop reason isn't `requires_action`, the value that marks a pause for a tool call. In the Python SDK, inside `match event.type:` in the loop over the stream's events, that case reads:

```python
case "session.status_idle":
    if event.stop_reason.type != "requires_action":
        break
```

**Don't** test repository work against the local experimental worker that `ant beta:worker poll` starts. It doesn't clone a session's repositories.
**Do** remember that this gap is silent: the session proceeds without the repositories, and no error reaches your client.